A wine importer uses a spreadsheet add-on that accepts a bearer token in a settings box but cannot sign AWS requests. The developer's plan is to paste in a permanent key from the AWS Console so that the add-on can have Claude tidy supplier descriptions.

Claude Platform on AWS offers a better fit: a short-term API key, generated from AWS credentials by the process that holds them and then handed over. It suits an LLM gateway, a serverless function, or any tool that supports bearer tokens but not AWS Signature Version 4 (SigV4), provided that the caller is separate from the process holding the credentials. The token lasts 12 hours at most.

The importer's own nightly script is a different case. A process that can generate the token locally already has SigV4 credentials, and SigV4 is usually the simpler choice there.